**Briefing: portfolio, private market and estate data in Claude for Financial Advisors**

Claude for Financial Advisors is Anthropic's suite of connectors and skills for advisory firms. Connectors give Claude access to outside platforms, and skills use the data for defined tasks. Three data partners explained their part in Anthropic's announcement.

**Addepar.** The company said it has built the data and intelligence foundation that the world's leading investment professionals rely on to manage nearly $10 trillion in assets, with governance, rigor and controls built natively into its platform. Its collaboration with Anthropic, it added, gives clients access to Addepar's portfolio intelligence in Claude.

**iCapital.** Private markets are becoming a larger part of client portfolios, iCapital said, and advisors need easier ways to navigate the complexity. The firm described its offering as a comprehensive marketplace combined with the data and infrastructure to manage specialized investments, and said that connecting this data through Claude "helps turn investment intelligence into actionable insights."

**Wealth.com.** By its own description, Wealth.com is the system of record that advisors trust for the estate and tax positions their clients actually have. It said that the record can answer questions directly inside Claude, "with every figure tracing back to the source document that produced it."

**Related skills.** The alternative investments brief pulls a household's alternative investments from iCapital or Addepar into a meeting-ready summary. The estate and tax brief checks a client's estate plan against actual account titling and beneficiaries, so that mismatches surface for the advisor to review.